A rolling 30-day log is the minimum that Anthropic recommends for activity on Claude in Microsoft Foundry. Thirty days is a floor, so longer retention of your activity logs also meets the recommendation. The stated purposes are understanding usage patterns and investigating potential issues. Logging for Foundry deployments uses Azure's own services, configured in your Azure subscription, and Azure Log Analytics can query and analyze the request/response logs.